The Oak National Academy connector, which brings Oak's resources for England's national curriculum into conversations with Claude, lists its tools by name in the Claude marketplace. Four of them have names that do not begin with `get-`, and they appear below together with one curriculum model tool and two changelog tools.

```
browse-curriculum
explore-topic
fetch
download-asset
get-curriculum-model
get-changelog
get-changelog-latest
```